# The Shape of the Claude with Amazon Bedrock Course

Claude Academy (academy.claude.com) hosts a course named Claude with Amazon Bedrock. It opens with a course introduction containing the lesson "Overview of Claude Models." Eight topical sections follow, in this order: working with the API, prompt evaluations, prompt engineering, tool use, Retrieval Augmented Generation, features of Claude, Model Context Protocol, and agents.

The first topical section, "Working with the API," starts with accessing the API and making a request. It continues to multi-turn conversations, system prompts, temperature and streaming, and its last two lessons are "Controlling model output" and "Structured data." A quiz on working with the API closes it.

"Prompt evaluations" comes second, ahead of prompt engineering. An "eval" is short for an evaluation. The section has six lessons: prompt evaluation itself, a typical eval workflow, generating test datasets, running the eval, model based grading and code based grading. The quiz on prompt evaluations follows the code based grading lesson. It is labeled Quiz 2 of 8 and is listed at 5 minutes, and the next lesson after it is "Prompt engineering."

The count of eight quizzes comes from seven section quizzes plus one final. Each section from working with the API through Model Context Protocol ends in its own quiz. The agents section has no separate quiz and leads into the final assessment quiz, which is the eighth. A completion badge is the last item in the course.